Examples attached to a tool aren't lost when that tool is loaded on demand in the Claude API. Once Claude finds a deferred tool through the tool search tool, what the API expands for Claude includes the examples as well as the definition itself. A developer can therefore combine `defer_loading: true` with tool use examples on the same tool, supplying those examples in its `input_examples` field.